**Adoption signals in a Claude Enterprise rollout**

Claude Academy's course on deploying Claude Enterprise organizes a rollout around five decisions, and the fifth is Visibility. Visibility covers two questions. One is what happened, which an organization answers by keeping a record. The other is whether the rollout is meeting its objective, and adoption signals help answer that one.

The numbers come from Claude Enterprise analytics, which an admin reaches in three places: the dashboard, Analytics chat, and the Analytics API. They report what members actually do with Claude. An admin compares those reports with the rollout objective to learn whether adoption is spreading through the organization or stalling in a few groups.

The common signals are of two kinds. *Breadth* signals describe how many members use Claude and whether usage is taking hold. *Depth* signals describe how much members rely on it. Faced with a low number, the admin first decides which kind it is, and then looks where that kind of problem lives.

Connector use illustrates the method. It is a depth signal, and it shows which of the organization's tools matter and how much Claude acts inside them. When it is low, the place to look is the organization's connector scope, and the question is whether that scope allows connectors to create value in members' workflows.

Both kinds of signal share a limit. They are leading indicators that an admin acts on: they establish that Claude is being used, and they do not report what the use produced. An organization that wants to see what the usage delivers pairs breadth and depth with the outcomes of the work itself.